A recipe-scaling app reads the first item of each Claude reply and prints it as the answer. Sometimes the first item holds no answer text, and the developer is unsure what the extra pieces are.

They come from thinking, the reasoning Claude does before it answers. A Messages API response can contain thinking blocks and redacted thinking blocks alongside the text. These blocks come with summaries and signatures, can be streamed, and can be sent back in later requests. By default the response leaves out the thinking text; `"display": "summarized"` fills each thinking block with a readable summary.

This Python SDK code for Claude Opus 5.6 picks blocks by type:

```python
client = anthropic.Anthropic()

response = client.messages.create(
    model="claude-opus-5-6",
    max_tokens=16000,
    thinking={"type": "adaptive", "display": "summarized"},
    messages=[{"role": "user", "content": "Scale a 4-serving recipe to 14."}],
)

for block in response.content:
    match block.type:
        case "thinking":
            print(f"Thinking: {block.thinking}\n")
        case "text":
            print(f"Answer: {block.text}")
```

To continue the conversation, send the blocks back unchanged, even empty ones.